Anyone who contributes to the repository behind `ant`, the official CLI for the Claude Platform, accepts a licensing term through the act of contributing. The contributing guide of anthropics/anthropic-cli sets out this agreement and points to the repository's `LICENSE` file. Under the term, contributors agree that their contributions fall under the Apache License, Version 2.0.